To say which MCP tunnel a new CA certificate belongs to, a request to the Claude Admin API places the Tunnel's ID in the URL. An ID looks like `tnl_01Hx9Kp2RtQvMn3sWbYdLcF8` and sits between `/v1/organizations/tunnels/` and `/certificates`. That slot is the string path parameter `tunnel_id` of Create Tunnel Certificate, a deprecated beta endpoint due for removal after a migration window.